Silence is all that a greenhouse automation company's developer gets after replacing the certificate for Claude's link to sensor readings. Five minutes on, the log holds no success message and no error.

On a Claude Enterprise MCP tunnel with your own server certificate, `TLS certificate reloaded` should be in the `mcp-proxy` log within 2 minutes. When it's missing and no failure is logged, the next move depends on how the files were written:

- **With `mv` or `install` on Docker Compose:** The proxy doesn't see files replaced that way. Create both containers again, and they start with the new files.
- **Any other way:** The proxy didn't see the files. Check that you wrote them to this install.

The developer's shell history shows `cp`, which points to the second case: confirming that the copy ran in this install's deployment directory.